**Phishing-resistant MFA as the Cyber Verification Program defines it**

Phishing-resistant multi-factor authentication, in Anthropic's Cyber Verification Program (CVP), means one of three methods: a FIDO2/WebAuthn security key, a passkey held on the device or in a password manager, or a smartcard/PIV. The definition is consistent with the CISA fact sheet "Implementing Phishing-Resistant MFA" and with NIST SP 800-63B-4. Five common methods do not qualify: SMS, voice, emailed codes, authenticator-app codes, and push approvals.